A junior in-house lawyer dislikes a vendor's liability clause and is tempted to delete it and paste in her own. It would be quicker for her, but she isn't sure how the other side will take it.

The `/vendor-ai-review` skill in Anthropic's `ai-governance-legal` plugin (repository `anthropics/claude-for-legal`) gives Claude a rule for redlines, the proposed edits to a contract: "Edit at the smallest possible granularity." Its reasoning is that a redline is a negotiation artifact, not a rewrite.

Wholesale clause replacement signals "we threw out your drafting." The skill calls it aggressive, notes that it forces the counterparty to re-read the whole clause, and points out that it discards the parts of their drafting that were fine. Surgical edits, such as striking a word, inserting a phrase or restructuring a subclause, signal "we have specific asks" and are faster to read, understand and accept.